**We're white-labeling our login page for each client. Can the Claude button pick up each client's palette?**

It can't. You get two choices over the look of a Claude sign-in or Linked billing button: how big it is, and whether it is the light or the dark version. The font, the colors, and the size of the logo compared with the words all stay as specified. For each client, choose the version that suits the page and set a size, but leave the palette alone.

Before rolling it out across clients, note the status of the feature. The button belongs to Claude Platform OAuth, a Beta Service, meaning prerelease software whose endpoints, parameters and behavior can change during the beta. It might not be suitable for production use.